**I selected my workspace on the Data retention page, but there's no Encryption key option. Our org is on Legacy ZDR, if that matters.**

It does matter. In a Claude Platform organization with legacy zero data retention (Legacy ZDR), attaching a customer-managed encryption key (CMEK) takes two extra actions in the Claude Console.

After choosing the workspace in the dropdown at the top of the Data retention page, select **Standard data retention**. That makes the **Encryption key** setting appear, and you can pick your Google Cloud KMS key there. Then, after you click **Save**, click **Accept** on the data retention terms.

This fits a prerequisite of CMEK on Claude Platform: the workspace has to be one that retains data. Attaching the key can't be undone.